Partway through replacing the certificate authority (CA) of a Claude Enterprise MCP tunnel, an administrator decides that the tunnel should also use a different certificate option. The order is fixed: the CA replacement gets finished first. After that, the administrator brings up a second install configured with the new option, and that install replaces the running one. This replacement is the procedure for changing the certificate option.